**Why a turn can end early in auto mode**

A turn in Claude Code may stop when the server has answered several times without a safety verdict. Auto mode depends on such verdicts, since a classifier model decides on Claude's actions in place of a permission prompt to the user. After repeated responses that carry no verdict, Claude Code is able to halt the turn. The behavior belongs to auto mode sessions that run under server-side classifier review.